**Q: I can't code at all, but I know my industry really well. Has anyone like me shipped real software with a Claude-based tool?**

Anthropic's *The Founder's Playbook: Building an AI-Native Startup* points to a product called Anything, which is powered by Claude and the Agent SDK, Anthropic's software development kit for building agents. According to the playbook, Anything has helped 1.5 million users turn ideas into working software products without writing code. One of them was a non-technical founder who built a full recruiting platform and was already selling it when the guide was written. Anything's AI agent handles the full build, which the playbook says lets solopreneurs (people running a business alone) double down on their domain expertise.